**The Deepgram notebook's system prompt: the task it sets**

The system prompt in the Claude Cookbook's Deepgram notebook (April 10, 2024) is the text passed as `system` to `client.messages.create` in the Anthropic Python SDK, with the model `claude-opus-5-5`. It asks for thoughtful, open-ended interview questions drawn from the given context, which is the audio transcript. It begins:

```python
system="Your task is to generate a series of thoughtful, open-ended questions for an interview based on the given context. The questions should be designed to elicit insightful and detailed responses from the interviewee, allowing them to showcase their knowledge, experience, and critical thinking skills. ..."
```